An operations engineer worries about one upgrade scenario: she changes nothing in her files, installs a newer Anthropic Terraform provider, and Terraform suddenly proposes to rebuild or modify resources that were fine yesterday. She wants to know whether the project regards that as a defect.

It does. REVIEW.md in anthropics/terraform-provider-anthropic names a class of breaking change called "the same configuration plans differently", with three kinds of entry:

- Forced replacement: `RequiresReplace` added or its condition widened, or `ModifyPlan` requiring replacement.
- An update, or a diff that never converges: a default added, changed or removed, `Computed` dropped, or normalization changed.
- `Read` turning the same API response into different state, state being what Terraform records for the user.

The file explains its concern with compatibility by noting that people apply old configurations unattended, gated on `terraform plan -detailed-exitcode`.